Noah wants a Stop button for the hour-long test runs that his Model Context Protocol (MCP) client launches. So far his only method is killing the connection.

SEP-1686 (Tasks, created 2025-10-20), which preserves the experimental tasks feature of the `2025-11-25` specification, handles this with `notifications/cancelled`. A task tracks a request's execution, but the notification targets the JSON-RPC request ID of the request that created the task, so Noah's client has to remember that ID. On receiving it, the receiver (the server) should immediately move the task to `cancelled` and cease all associated processing.

Notifications are asynchronous, so the stop may not be instantaneous; the server should make a best-effort attempt to halt as quickly as possible. If the task is already `completed`, `failed`, `cancelled` or `unknown`, the server should ignore the notification.

The draft specification moves tasks into the `io.modelcontextprotocol/tasks` extension (SEP-2663).